The same line scrolls past again and again on Omar's screen, ending in `poll failed: self signed certificate in certificate chain — retrying in 1s`. His university's network team recently placed a TLS-inspecting proxy in front of outbound traffic.

The line comes from the orchestrator of his Claude Code self-hosted environment (public beta, Team and Enterprise plans), the process that uses his `spawn-runner` hook to start the runners that execute cloud sessions. The orchestrator doesn't trust the certificate authority (CA) behind the certificate it received, so it keeps retrying.

Omar sets `NODE_EXTRA_CA_CERTS` in the orchestrator's environment to a PEM file with the proxy's root CA. He sets the same variable for the runners that the `spawn-runner` hook starts. To confirm the fix, he checks that `connected` is `true` in the body returned by the orchestrator's `/healthz`.